**One of my users is in Manual mode in the Claude tab and says a shell command just never ran, and there was no pop-up asking to allow it. I'd have expected Manual mode to ask. Is something broken?**

Probably not. On an LLM gateway deployment of Claude Desktop 19.28495.1 or later, Claude tab sessions in **Manual** mode send shell commands to the model provider behind the gateway for a safety review. When that review flags a command, the command is stopped and no one gets an approval prompt, neither the user nor anybody else. A flagged command therefore matches what your user describes. A missing verdict is less likely to be the cause, since a command with no verdict at all usually runs in **Manual** mode.